**Q: First week with the Messages API. A coworker's script for Claude Opus 4.8 grabs the first content block as the answer. Can I reuse it on Claude Fable 5.2 if I never turn thinking on?**

Not safely, because leaving out the `thinking` field means something different on each model. On Claude Opus 4.8, thinking stays off unless you ask for it. On Claude Fable 5.2, a request with no `thinking` field runs with adaptive thinking, where the model determines when and how much to think. The response can then carry `thinking` blocks before the `text` blocks, so `content[0].text` may point at the wrong block. Loop over the content blocks and pick the ones whose `type` is `text`.